The opening instructions of an IT helpdesk agent have grown a paragraph of if-then logic about when exhaustive troubleshooting is active. The developer wonders how much of that belongs there.

In Anthropic's orchestration mode example for the Claude API, none of it does. An orchestration mode is a session-level switch for fanning tasks out to parallel subagents, and the Python example's top-level system prompt never mentions it:

```python
SYSTEM_PROMPT = (
    "You are a helpful general-purpose agent. Answer the user's request directly."
)
```

The mode's state reaches the model only through mid-conversation system messages, which turn it on, refresh it and turn it off. Because the top-level `system` field stays the same, the cached prefix is preserved. The helpdesk agent can keep a generic prompt and send the state the same way, provided its model and platform support mid-conversation system messages.